**A tool result for an archived Managed Agents session: why it is discarded**

If a Claude Managed Agents session was archived, resending an event to it gets the same refusal, so the Python reference custom tool loop (needing Python 3.11+ and `anthropic` 2.19.0+) prints a message and abandons the event. That treatment covers statuses below 500, with five exceptions: 401 and 403 propagate as errors, while 408, 409 and 429 are tried again. Server errors (5xx) and failures carrying no status code, which are handled as 500, are retried too, with 10 seconds between attempts. These rules apply to an `APIError` from this beta call:

```python
await sessions.events.send(session.id, events=[event])
```